Thirty minutes are booked with the primary owner of a cruise operator's Claude Enterprise organization. The developer who booked them hopes to walk out with credentials for two tools: one charts usage and cost, and the other lists activity records.

Both tools take an Enterprise Admin API key, the scoped credential created in claude.ai for a Claude Enterprise organization. Each has a prerequisite that comes before key creation, so the developer checks them ahead of the meeting:

- The activity tool needs Compliance API scopes. The Compliance API must be enabled first.
- The charting tool needs the `read:analytics` scope. The organization must first get access to the Claude Enterprise Analytics API.

With both in place, the primary owner, who can select any scope, creates the keys on the API settings page. Scopes can't be added later, so the developer brings the complete list.